# Troubleshooting: `400` `thread_unsupported_request` on the Claude Messages API

**Symptom.** A request to `/v1/messages` that includes `thread` fails with status `400` and the error `thread_unsupported_request`.

**Cause.** The `thread` field uses message threads, which hold a conversation, its system prompt and its tools on the server side. Threads are not eligible for zero data retention (ZDR). Under Legacy ZDR and under EFS ZDR (the Enterprise Frontier Safeguards arrangement, in beta), the Claude API blocks some requests that carry `thread` and returns this error.

**Fix.** Remove `thread` and send the full conversation in the request.

**Why threads are excluded.** A thread's contents stay in memory, encrypted under a server-managed key. They are never written to durable storage and are deleted no more than 1 hour after the thread was last used. The feature is still marked ineligible for both ZDR and HIPAA readiness. Using it does not change your use of other ZDR-eligible features.

**If the conversation uses async tools.** Async tools (the wait tool, or tool results with `status: "running"`) are ZDR eligible and, off a thread, store nothing extra. On a thread, the thread's retention covers running calls along with the rest of the conversation. Dropping `thread` therefore also removes that storage. Async tools are not HIPAA eligible either way.

**Why other ineligible features did not fail.** Under Legacy ZDR, blocking is the exception. A request to a feature marked "No" goes through unless the feature eligibility table says otherwise. The Batch API stores jobs, the Files API stores files, and code execution keeps persistent containers, with that data retained under each feature's documented policy, outside Legacy ZDR.

**Unsure whether Legacy ZDR applies?** Read your contract terms or ask your Anthropic account representative.